**Ranking a long list of candidate targets**

Mei is a doctoral student with far more candidate drug targets than her lab can follow up. Her supervisor wants the shortlist chosen in a methodical way, with some measure of how each candidate relates to the disease they study.

The Open Targets Platform addresses this kind of problem, according to the listing for the Open Targets plugin in the Claude marketplace. The listing calls it a comprehensive tool that supports systematic identification and prioritisation of potential therapeutic drug targets. It also states the method: the platform integrates publicly available datasets to build target-disease associations and to score them. A target-disease association is a link between a potential drug target and a disease.

Two parts of that description match Mei's situation. The approach is described as systematic, which her supervisor asked for, and the associations are scored, which relates to her need for a measure.